A developer might want fewer failed joins and fewer low-quality first minutes in a Zoom integration. Another might need a clear pass/warn/fail decision before the Meeting SDK or Video SDK user experience launches, or structured diagnostics to feed support workflows. According to the partner-built Zoom plugin for Claude, these three needs are when to run Zoom's Probe SDK ahead of join/start flows, a pattern it documents under the name "Probe SDK Preflight Readiness Gate".